**Is a local session transcript a log of everything that happened on the user's computer?**

*That's how I've been describing the Compliance API transcripts to my team.*

That description overstates it. In the Claude Enterprise Compliance API, a local session transcript (for a session on a user's machine, such as Cowork or Claude Code) shows what Claude was asked to do and what it returned. It is not a record of what occurred on the device.

Local transcripts and remote ones, which cover sessions in the cloud, share the same core contents. User prompts come back as `text` blocks, assistant responses come back as text output only, and tool calls are included along with their results.